Two ways of reusing document-to-text extraction exist among skills in Anthropic's Claude for Healthcare plugin. One is to invoke `scripts/extract.ts` directly, which is what other skills such as fhir do. The second is to import the extraction functions in code, the approach of the contracts skill, which also keeps the caching of its ingested documents on its own side. The shared extractor behind both approaches is doc-extract.